Samir is building an interactive booking calendar that appears inside Claude chats. He wants the calendar itself to send people through a sign-in with their scheduling account, handled by the embedded page's own code.

The calendar is an MCP App, interactive UI that an MCP server renders inside a Claude conversation. On the server it consists of a resource with a `ui://` URI holding the HTML, plus a `_meta.ui.resourceUri` field on the tool that points to it. A host that supports MCP Apps renders that HTML in a sandboxed frame.

The setting Samir needs is `ui.domain`. Setting `ui.domain` for Claude lets conversations share one sandbox origin, and an MCP App's UI needs that shared origin if it runs its own OAuth flow. Since his calendar does run its own OAuth sign-in, he should set `ui.domain` for it.